# Workshop handout: four starter projects for Anthropic SDK tracing

Today's lab traces Claude requests with OpenTelemetry. The Anthropic SDK offers this in eight languages; we prepared blank projects for Go, TypeScript, Ruby and PHP, and the remaining four are Python, C#, Java and Rust. Whichever you choose, begin by getting the latest SDK release. The starter projects contain neither the Anthropic SDK nor the OpenTelemetry SDK, so run both lines for your station. The second line supplies OpenTelemetry with a console exporter, which prints spans, the records of traced operations.

**Station 1, Go.** Include `/v2` when typing the module path.

```bash
go get github.com/anthropics/anthropic-sdk-go/v2@latest
go get go.opentelemetry.io/otel/sdk go.opentelemetry.io/otel/exporters/stdout/stdouttrace
```

**Station 2, TypeScript.** Count four OpenTelemetry packages on the second line.

```bash
npm install @anthropic-ai/sdk@latest
npm install @opentelemetry/api @opentelemetry/sdk-trace @opentelemetry/context-async-hooks @opentelemetry/core
```

**Station 3, Ruby.** The starter `Gemfile` has no `anthropic` line, which is why the command is `add`.

```bash
bundle add anthropic
bundle add opentelemetry-sdk
```

**Station 4, PHP.** Guzzle, with the constraint `^7`, goes in alongside the SDK.

```bash
composer require "anthropic-ai/sdk" "guzzlehttp/guzzle:^7"
composer require open-telemetry/sdk
```

**Bringing your own project?** Two adjustments may apply. Ruby participants whose `Gemfile` already lists `anthropic` replace the first line with `bundle update anthropic`. Participants in any language whose project already uses the OpenTelemetry SDK leave out the second line, because that install exists only for applications that lack it.